**An older Transcript is gone from the bucket**

A Transcript that was in your bucket and is now missing may simply have reached its expiry. Storage in your own cloud account isn't indefinite for these files: Transcripts, Safety Case files, and the responses your team writes each last for the number of days set for them. On Claude Platform, under Enterprise Frontier Safeguards (EFS, in beta), the mechanism behind this is the set of lifecycle rules in the setup file.